**Q: Steps to move a Zoom app from classic to granular scopes?**

Classic scopes are Zoom's legacy OAuth scopes and granular scopes are the newer fine-grained ones. The Zoom plugin's zoom-oauth skill lays out the migration in five steps:

1. Go to Manage, select the app, and edit it.
2. On the Scope page, open the Development tab and click **Migrate**.
3. Review the granular scopes that were assigned automatically, remove those you don't need, and mark the optional ones.
4. Test.
5. Switch to the Production tab and click **Migrate**.

Migrate is clicked twice, first on the Development tab and then on the Production tab, with the review and testing done between the two.